Two Messages API calls are involved when a Claude conversation's early turns are summarized and its recent turns preserved, and each one carries the beta header `compact-2026-09-04`. The first call holds the older messages only and adds `"compaction": { "type": "summarize" }`, alongside ordinary fields such as `"model": "claude-opus-5-6"` and `"max_tokens": 16000`. The second call continues the conversation from the returned block. Together they make up keep-tail compaction, which is in beta.